**How do I know prompt caching is actually working in Go?**

*I added `CacheControl` to my system prompt and the Claude API call succeeds, but nothing in the reply text tells me whether the cache was hit. Where should I look?*

Check the usage data on the response. The Anthropic Go SDK exposes two token counts for prompt caching: `resp.Usage.CacheCreationInputTokens` for cache creation and `resp.Usage.CacheReadInputTokens` for cache reads. Print both after each call:

```go
resp, err := client.Messages.New(context.Background(), params)
if err != nil {
    log.Fatal(err)
}
fmt.Println("cache created:", resp.Usage.CacheCreationInputTokens)
fmt.Println("cache read:", resp.Usage.CacheReadInputTokens)
```

Send the same request twice and compare the numbers. Tokens counted in `CacheReadInputTokens` are the sign of a hit.